A freelance translator types quickly and often spots a typo right after sending. He remembers that Claude Desktop once offered a button to change a chat message that was still waiting for Claude's reply. After an update the button is gone, and he assumes that his installation is broken and thinks about reinstalling.

Nothing is wrong with his copy. Claude Desktop v19.9903.0 (2026-12-10) reverted the Edit button on messages that wait for Claude's reply in a chat. The change was listed among the general changes to the app in that release.

On v19.9903.0, then, the missing Edit button on a waiting message is expected, and reinstalling the same version would not restore it. The revert concerned one case only: messages in a chat that are waiting for Claude's reply.